System prompts written for Claude Opus 4.8 made Claude Opus 5 more expensive without making it more accurate. Anthropic measured this on 44 support tickets in August 2026, using six prompts that each added one older pattern to a clean prompt. Cost per ticket was 36% higher on Claude Opus 5 than on Claude Opus 4.8. Auditing the prompts against the newer model cut its cost by 14%, from about 3.43 to 2.93 US cents per ticket; the 14% comes from unrounded means, and the rounded figures give 14.6%.